**I set my Cowork session to skip all approvals, so I figured Claude could pull any local file into an artifact. It got refused anyway. Bug?**

It's expected behavior. In a Cowork session on your machine in the Claude Desktop app, a file that Claude Code can't confirm is a regular file inside the connected folders needs an approval card. A session that can't show that card, such as one set to skip all approvals, refuses the read. The Artifact tool result begins:

```text
Reading a local file from outside this session's connected folders, or through a link, needs the approval card, and no one can answer it in this Cowork session.
```

When the file couldn't be examined at all, the message names that failure instead, such as `cannot read file_path (ENOENT)`.